**The `mid-conversation-system-clear-at-2026-08-21` beta**

`mid-conversation-system-clear-at-2026-08-21` is the Claude API beta header that enables turn-scoped system messages, marked with `clear_at: "next_user_message"`. Such a message replaces the pattern of injecting a reminder and deleting it on the following request, which invalidates the prompt cache. The client leaves the message in the transcript. It works on the models that accept mid-conversation system messages: Claude Opus 4.8, Opus 5, Opus 5.5, Opus 5.6, Fable 5, Fable 5.1, Fable 5.2, Mythos 5, Mythos 5.1, Mythos 5.2, Sonnet 5.5, Sonnet 5.6 and Haiku 5.5.